# Design note: Claude Code confirms the destination before it acts

Two Claude Code features follow the same rule: confirm where an operation will land, and refuse it when that cannot be confirmed.

## Messages between sessions

A cross-session message travels from one of your sessions to another through the target's inbox socket. Before writing to a session on the same machine, Claude Code checks that the socket is the endpoint the message was addressed to. A failed check stops the send, and the target receives nothing. For a message Claude sends, the sender's tool result shows the refusal:

```text
Failed to send to api-worker: Refusing to send: reply target is a symlink
```

A symbolic link at the socket path is refused because it could steer the message to an endpoint the target session did not create. The other wording, `cannot vet reply target`, covers a path that Claude Code could not inspect at all, after a permission error for instance.

## Files and searches

File access has two moments: the check against permission rules, and the point at which the tool opens the file or starts the search. Claude Code confirms the path's resolution again at the second moment. If it cannot confirm that the path still leads to the approved location, it declines the read, write or search, and Claude receives a tool result such as `Refusing to read /path/to/file: its symlink resolution changed after permission was checked`.

This coverage grew over time. Before v2.1.251 the second check applied only to file writes, so a link swapped after the permission check could silently redirect a read or a search. Those earlier versions show only the parent-directory, through-symlink and symlinked-directory write refusals.

In both features the refused operation does not run, so you usually need to do nothing.